# Briefing memo: what holding our own encryption key for Claude Platform would and would not give us

**To:** Head of engineering
**Re:** Customer-managed keys (CMEK)

You asked for a short account before we spend time on this.

**The mechanism.** We keep a key in AWS KMS, Google Cloud KMS, or Azure Key Vault, and Anthropic encrypts our data with it. If we disable the key, Anthropic loses the ability to decrypt what it protects within about an hour.

**Its limits.** Disabling or revoking the key is a control over decryption, and it erases nothing. The data remains, reads that took place earlier are not reversed, and a small set of records lies outside the key altogether. Deleting the key is a separate act that cannot be undone.

**How we would qualify.** Access is granted to the organization, through either Enterprise Frontier Safeguards (EFS) or Enterprise Data Controls. EFS is still in beta. It is available under our agreement with Anthropic, for example the Internal use only terms, the Commercial Terms of Service, and the Service Specific Terms. If we prefer not to go through EFS, we can contact our Anthropic account team about CMEK access or apply for Enterprise Data Controls.

**What a workspace gives up.** After a key is attached, the workspace cannot move to Legacy ZDR. Attachment may also enable Access Transparency there, which has no off switch. A key disables some features too, and Anthropic advises checking that list in advance.

**Proposed next step.** I compare the features a key turns off with what each workspace uses, then report back before anyone attaches a key.